A grader that marks cases wrongly, a harness that breaks, content organized so the model never reaches it, and run-to-run randomness share one property: editing the content of a Claude-powered app does not fix them. These four causes account for more and more of the failing eval cases once the simple missing-content problems are solved. They fall outside the premise that the tuned artifact is behind each failure, which is the premise of the analyze -> apply -> run loop in the `/claude-api hillclimb` workflow.